# Code tools in anthropic-sdk-ruby compared

The repository of the Anthropic SDK for Ruby assigns separate jobs to six tools. Four of them are tied to file types, and the others support editing.

| File pattern | Formatting | Other checks |
|---|---|---|
| `*.rb` | rubocop | linting by rubocop |
| `*.rbi` | syntax_tree | verified by sorbet |
| `*.rbs` | syntax_tree | verified by steep |

Sorbet and steep are two separate type checkers, and the library supports both. Each one verifies its own kind of file.

For editor support, the repository's CONTRIBUTING.md compares two tools whose strengths are opposite:

| Tool | Go to definition | Auto-completion |
|---|---|---|
| Ruby LSP | quite good support | not well supported |
| Solargraph | not well supported | quite good support |

Ruby LSP and Solargraph can be installed side by side.

Sorbet also appears in the guide as an editor tool. It should mostly work out of the box when someone edits the library directly, with two caveats that arise because `*.rb` and `*.rbi` files are colocated in the same project. First, sorbet might get confused on go to definition and may not always navigate to the correct location. Second, every generic type in the `*.rbi` files carries a spurious "Duplicate type member" error. Neither issue should otherwise show up when the library is used as a dependency.